# How to turn off or move a Claude Approvals organization policy

An organization policy applies Claude Approvals rules across a GitHub organization from a policy file in one config repository. You can switch it off or point it at a different config repository.

**Prerequisite for a move.** Only an Owner of your Claude organization picks another config repository. For a github.com organization, the Owner must first connect their GitHub account in the browser, and that account must belong to the GitHub organization that the policy applies to. When the new config repository is owned by a different github.com organization, membership in both is required.

**Steps**

1. Open your repositories' policy files and remove every reference to the current config repository: `"@name"` for shared locals and `org/<name>` for shared custom classifiers. A reference can stay if you are moving to a config repository that defines the same name.
2. For each repository that will end up with no rules, check how GitHub treats stale approvals, and stop requiring the **Claude Approvals** check.
3. Using an Owner role or the Claude Ship Admin permission, go to **Organization settings > Claude Ship** (claude.ai/admin-settings/claude-ship). Click **Edit** on the row for the GitHub organization. Turn off **Organization policy**, or have an Owner choose another **Config repository**.
4. Dismiss Claude's approving reviews on the open pull requests of every repository that now has no rules.

**What a leftover required check does.** While the **Organization policy** switch is off, a **Claude Approvals** check that is still required on the default branch normally ends neutral in a repository with no policy file. GitHub treats a neutral result as passing, so that requirement doesn't hold back those pull requests.